**Q: Is this a typo? A config in our repo has Claude Sonnet 5 on top and `claude-haiku-5-5` inside the advisor tool.**

It is a supported pair. With the advisor tool (beta), Claude Haiku 5.5 and Claude Sonnet 5 can advise each other, and each can advise itself:

```json
{
  "model": "claude-sonnet-5",
  "tools": [
    {"type": "advisor_20260301", "name": "advisor", "model": "claude-haiku-5-5"}
  ]
}
```

As executors, the role set by the top-level `model`, the two have identical options. Beyond Haiku 5.5 and Sonnet 5, they accept Claude Mythos and Claude Fable at 5.2, 5.1 and 5, Claude Opus 5.6, 5.5, 5, 4.8 and 4.7, and Claude Sonnet 5.6 and 5.5. They do not accept `claude-opus-4-6` or `claude-sonnet-4-6`, and either choice returns a `400 invalid_request_error`.